Priya builds an internal admin dashboard for her company's Slack setup. When a colleague clicks a row, she wants the detail panel to load that single attachment record and nothing else. Her current code pulls every attachment and filters the result in the browser.

The Claude API has a beta Claude Tag endpoint for exactly this lookup, called Get Bundle Target. A Bundle Target is one Bundle attached to one Slack channel or one Slack workspace. The endpoint retrieves a single one:

```
GET /v1/organizations/claude_tag/bundles/{bundle_id}/targets/{target_id}
```

Priya fills in `bundle_id` with the Bundle's identifier, which starts with `capp_`, and `target_id` with the Bundle Target's identifier, which starts with `btgt_`. The response describes that one Bundle Target, so the filtering step in the browser can go.